**Finding and running commands from the Claude Code prompt box in VS Code**

To look through available commands like `/usage` and `/remote-control`, narrow the list and run one, type `/` in the prompt box of the Claude Code extension for VS Code and pick **Slash commands** (extension v2.1.257 onward). The list that `/` brings up is the command menu, which also holds entries for changing Claude Code's setup. A terminal icon beside an entry means that it will open in the integrated terminal of VS Code.